**Q: I'm adding a custom classifier to Claude Approvals, and Claude's comment on my PR says "rules still hold on these files". Did I break something? Should I have split the definition and the policy edit into two PRs?**

Nothing is broken, and one pull request is correct. The classifier's `def.yml` and the `.claude/approvals.yml` edit that names it go in together. When the rule that you edited is enforced, the "rules still hold on these files" warning is expected, and it doesn't block the merge.

The part to check is the **Policy files in this change** section of Claude's comment. Merge once that section reports no refusal. This applies to Claude Approvals in its public beta for Team and Enterprise organizations.